**Q: Porting a Messages API project to Managed Agents. I plan to copy my web fetch config unchanged, including `max_uses` and `citations`. Any catch?**

Yes, those settings do not carry over. For the web fetch tool, which lets Claude retrieve full webpages and PDFs, Managed Agents does not offer three settings: `max_uses`, `citations` and `cache_control`. Leave them out of the ported configuration.

What you can set in Managed Agents are domain lists, with no paths, and `max_content_tokens`. Both go on the `web_fetch` entry of the agent toolset, and web fetch is already on by default once that toolset is added. In the Messages API, by contrast, `max_uses` and `citations` are available and go on the `web_fetch` tool in the request's `tools`.